**Repeating a service account removal**

A cleanup script that retries a request to remove a service account from a workspace does not need special handling for a membership that is already gone, because the Claude API answers 200 in that case too. The status alone therefore does not show whether this particular request did the removing. This behavior is the idempotent removal of the Delete Service Account Workspace Member endpoint, which is called with an `org:admin`-scoped OAuth access token.